# Timeline: How an Anthropic employee learns to work with AI

Anthropic says the instruction in Claude Academy, its AI learning offering, mirrors the way it educates its own staff. Its August 20, 2026 post on Claude Academy described that internal path, which can be laid out in order.

**First day and onboarding.** Anthropic believes the journey to AI fluency starts on an employee's first day. All employees are taught three subjects during onboarding: the 4D AI Fluency Framework, best practices on managing what agents know, and how fast the AI exponential moves. They practice making intentional decisions about which tasks AI should do and which they should do themselves. They also study the mistakes AI tends to make, so that they can review AI-generated work more effectively.

**After onboarding.** Employees are offered "ever-boarding" programs, Anthropic's term for always-on onboarding. These go deeply into AI's capabilities and limitations and cover evidence-based practices for working on human-agent teams. Anthropic says that in a field moving this fast, continuous learning is expected of every role.

**Alongside instruction.** On top of live and online teaching, every employee has Claude-powered tools such as Claude Tag, meant to give instant answers to virtually any question about the company, the job, or the employee's specific onboarding plan. Slack channels for IT, legal, and benefits are moderated by Claude.

**Once employees are fluent.** Anthropic reports seeing AI-fluent employees form teams flexibly around real problems, take on projects with expanded scope, and learn from company experts at scale. For Anthropic, AI fluency is "the foundation required to have impact."